The MCP server behind a genealogy-research app answers at `/mcp`, and its developer worries that this part of the address will get lost between Claude Platform and the server. His instinct is to bake it into the forwarding target as `http://10.1.2.3:9000/mcp`.

That value stops the configuration from loading. The MCP tunnel proxy (MCP tunnels on Claude Platform are in research preview) rejects any upstream in `routes` that includes a path, reporting `invalid upstream (must be scheme://host:port)`.

The path isn't needed there anyway. Route matching considers only the hostname, and the request's path and query string are forwarded to the upstream MCP server unchanged. A request that arrives for `/mcp` reaches the server as `/mcp`. The correct entry ends at the port:

```yaml
tunnel_domain: <tunnel-domain>
routes:
  records: http://10.1.2.3:9000
```